**Second EFS bucket in the same AWS account: reuse the stack?**

*We already connected one S3 bucket with CloudFormation. Now we want another. Is there a one-per-account rule, and can the existing stack manage both?*

No such rule applies: you can connect more than one bucket for Enterprise Frontier Safeguards (EFS, the beta Zero Data Retention offering that uses customer-owned storage) in the same AWS account. The existing stack can't cover both, though. Every bucket needs its own CloudFormation stack, so create a separate stack for the new one. Teams that use Terraform follow the equivalent rule and give each bucket its own Terraform folder. Three buckets in one account, for example, would mean three stacks or three folders.